**Q: Put `"type": "sdk"` on a server in `.mcp.json`. Claude Code prints a warning and ignores it. Bug?**

No, it's intended. Claude Code 2.1.274 (September 17, 2026) changed MCP (Model Context Protocol) entries marked `"type": "sdk"` to be skipped with a warning. That type refers to an in-process server, and only an SDK host application can register in-process MCP servers.

Moving the entry to a different file won't get around the rule. The change covered all four places where such an entry could appear: `.mcp.json`, settings, plugins and agent files. If you need the server to run in-process, it has to be registered by the SDK host application rather than declared in one of those configuration locations.